**Q: The web pages I get from Claude work fine but feel generic to me. A coworker says prompting can't do anything about design taste and I should restyle by hand. Is that right?**

Your coworker is overlooking a guide written for this problem. "Prompting for frontend aesthetics", by Prithvi Rajasekaran, is an October 2025 recipe in the Claude Cookbook at platform.claude.com/cookbook. Its subject is how to prompt Claude for frontend designs that are distinctive and polished and that avoid generic aesthetics. The lever it works with is the prompt, so read it before committing to manual restyling. It's tagged Responses and Skills in the cookbook.